**Before a hospital system relies on AI, what does Epic say it needs, and how did Epic's early features support that?**

Seth Hain, Epic's SVP of R&D, said organizations need two abilities: to evaluate AI before taking it into production, and to monitor it on an ongoing basis. One example he gave Anthropic was an early capability Epic released that summarized the medical record. The summary included links to the parts of the record where clinicians could go and verify it. In Hain's account, that provided a foundation, so that when an organization moves to more agentic capabilities, both the organization and its users already have confidence.